Four customers of a diagramming tool say they never got the quick sign-up offer when adding its connector in Claude, though others did. In sign-up from your connector (Signing in with Claude, beta), the person's account can suppress the **Continue with Claude** dialog box. Claude doesn't display it when the person:

- already has the connector and finished signing in to the product; removing the connector and adding it again brings the box back
- belongs to a Claude Enterprise organization
- is adding the connector for a whole Team organization; members see the box when they first connect
- has an admin who manages how members sign in to the connector

One exception can mislead a developer who tests with an Enterprise account: the connector's test page on claude.ai can display the dialog box for Enterprise accounts too.